The wall display at a food-truck ordering platform draws a seven-day line of tokens per model. It was built on the legacy daily report and expects ordered days with no gaps.

With the Python SDK, the beta Usage and Cost Analytics API supplies the data like this:

```python
import anthropic

client = anthropic.Anthropic()

rows = client.beta.organization.analytics.usage.list(
    starting_at="2026-09-01T00:00:00Z",
    ending_at="2026-09-08T00:00:00Z",
    time_bucket_width="1d",
    group_by=["model"],
    limit=1000,
)

for row in rows:
    print(f"{row.starting_at} {row.group.model}: {row.usage.total_tokens}")
```

Three steps turn those rows into the old shape. Adding `order_by=time&order=asc` to the request, which this sample omits, puts the days in chronological order. Grouping rows by `starting_at` rebuilds one entry per day. Days with no row get a zero, except recent ones: their data might not have arrived, so a zero there could draw a drop that never happened.